An engineer at a logistics company is building an agent that reads a large codebase, edits files and fixes failing tests. She needs to pick a model and doesn't want to benchmark every option before she starts.

On Claude Platform, her starting point is Claude Opus 5.6, whose model ID is `claude-opus-5-6`. It is the recommended default for most work, and that includes complex agentic coding like hers.

Later she adds a job that investigates a hard architectural question over a very long run. For the hardest long-running agentic and research tasks, the step up is Claude Fable 5.2, with the ID `claude-fable-5-2`. Its pricing is 2x that of Claude Opus 5.6, so she uses it for that one job and leaves everyday coding on the default. She selects either model through the `model` field of a Messages API request.